Priya leads a small backend team and has been teaching herself Claude Code from scattered blog posts. She wants one ordered path that she can also hand to two new hires. Claude Academy has a course for this, called "Claude Code in action".

The course is organized into four teaching sections, listed in this order:

1. "Steer the work"
2. "Configure Claude"
3. "Automate repeat work"
4. "Verify and share"

A quiz follows the fourth section. Priya can find "Claude Code in action" under Courses in Claude Academy, start at "Steer the work", and move through the other three sections in turn. Her new hires can follow the same sequence and finish with the quiz, so all three of them cover the same four themes.